`publicInternet` is the widest `egress.mode` value in `cma-values.yaml` for self-hosted Claude Managed Agents on Kubernetes. It gives each sandbox pod access to your servers, the dispatcher, a DNS server and the public internet. The cost is that code running in a sandbox can send any data it can read to the public internet. Reserve it for commands that need the whole internet, run by agents that handle neither sensitive data nor untrusted content. In other cases, select `closed` or `gateway` before you install the sandboxes.